Jonas, a data analyst, had added his company's plugin repository to Claude Desktop by himself months ago. One morning his own entry is gone, and the same plugins sit in a section of the **Plugins** page with a label he hasn't seen before. He asks IT whether something broke.

This is the expected behavior in Claude Desktop on 3P. A plugin marketplace, meaning a `marketplace.json` catalog of Claude plugins, that an organization adds to its configuration appears as its own section of the **Plugins** page, labeled **Managed by your organization**. It replaces a marketplace that a user added if the two have the same `repo`, `url`, or `name`. A match on any one of these is enough.

In Jonas's case, IT configured an entry with the same `repo` that he had added, so the managed marketplace took the place of his.